A farm management app includes a weather lookup that growers need only occasionally. Its developer wrote a keyword filter that guesses, before each request, whether Claude should see that tool, and the guess is often wrong.

The Claude API handles this through deferred loading, used together with the tool search tool on Claude 4.5 and later models. Adding `"defer_loading": true` beside `name`, `description` and `input_schema` marks a tool for on-demand loading:

```json
{
  "name": "get_weather",
  "description": "Get current weather for a location",
  "input_schema": {
    "type": "object",
    "properties": { "location": { "type": "string" } },
    "required": ["location"]
  },
  "defer_loading": true
}
```

A tool marked this way enters Claude's context only after Claude discovers it by searching. Tools that lack the field load into context immediately. The `tools` array also needs a search entry, such as `tool_search_tool_regex_20251119`, so that Claude has a way to find the deferred tool.